`cache_miss_reason.type` is the label that cache diagnostics, a stable feature of the Claude API and Claude Models on Google Cloud (Anthropic managed), puts on a prompt cache miss after comparing a request with an earlier one. It discriminates a union of six variants: `model_changed`, `system_changed`, `tools_changed`, `messages_changed`, `previous_message_not_found` and `unavailable`. Each response carries only the earliest divergence between the two requests. Fix the reported cause first, because other differences further along in the request may be hidden behind it.